**Q: Once I paste my copy in, what does the marketing-claims-review skill actually do with it?**

The skill, from the product-legal plugin in Anthropic's claude-for-legal repository, lays out four steps for Claude:

1. Extract every sentence or phrase that asserts a fact, makes a comparison or promises something. Pure puffery stays off the list.
2. Classify and check each claim.
3. Check the copy against the product.
4. Produce the output.

Step three asks whether the product really does what the copy says, and it is answered by checking the PRD (product requirements document) or asking the PM (product manager). The skill names a common kind of drift here: the copy was written from an early spec, the product changed, and nobody updated the copy.